Claude data residency currently has three limitations. Rate limits are shared across all geos. Inference geo, which controls where model inference runs, accepts only `"us"` and `"global"`. Workspace geo, which controls where data is stored at rest and where endpoint processing occurs, is available only as `"us"` and can't be changed once the workspace is created.